**What `MAX_MCP_OUTPUT_TOKENS` doesn't change in Claude Code**

`MAX_MCP_OUTPUT_TOKENS` caps the tokens in Claude Code's MCP (Model Context Protocol) tool responses, with a default of 25000, but one rule applies independently of its value. If a tool has no `anthropic/maxResultSizeChars` annotation and returns a successful text result longer than 50,000 characters, Claude Code saves that result to a file. Raising the variable doesn't prevent this.